**Q: Hi! My coding helper has to tell Claude something like "tests are now passing" deep into a session. The system prompt feels like the natural home for that. Good idea?**

For prompt caching it's the costly spot. On October 20, 2026, Anthropic added 25 tokens to a cached Messages API conversation of about 101,000 tokens on Claude Fable 5.1, Claude Opus 5.5, Claude Sonnet 5.5, and Claude Haiku 5.5, using the 5-minute cache. Placed at the front or the end of the system prompt, the text caused a request that read nothing from the cache and wrote all 101,000 tokens. Sent as a mid-conversation system message, or as a status line at the end of the newest user turn, it let the request read all 101,000 and write only the 25 new tokens.